**Worked example: building an assignment that shows students' decisions**

A marketing instructor is taking Claude Academy's Teaching AI Fluency course and reaches the lesson "Designing assignments for AI Fluency." She sets aside the estimated 10 minutes for its "Assignment Architecture" exercise, which is meant to produce a comprehensive assignment that develops AI Fluency and assesses it too. As the exercise directs, she returns to the AI conversation about assessment design that she began earlier.

Her first choice is one of focus. The course describes assignment types that include outcome-based, process-based, and reflection-based work, and it leaves her free to use one type or a combination. In past terms she has received finished campaign briefs with no view of how students arrived at them, so she leans toward process.

Process-based assignments address that gap, because they use documentation to make invisible decision-making visible. She weighs the course's two examples, annotated chat logs and recorded narrations, and selects the annotated chat log. Each student will submit their AI conversation with notes on the decisions they made along the way.

Next she applies the principle of iteration, which means building in opportunities for refinement that showcase growth. Her original plan had a single deadline. She changes it so that students submit a first brief, refine it, and then submit a second version with the annotated log covering both rounds.

The result is a combination. The brief is a product, which gives the assignment an outcome element, and the annotated log supplies the process element. The revision round lets her see how each student's work changed between versions.